**`network.tlsTerminate` in srt: how a tunnel begins**

`network.tlsTerminate` is the option in Anthropic Sandbox Runtime (srt) that makes its proxy terminate TLS. With it set, a CONNECT request (a client asking the proxy for a tunnel) to an allowed host that is not in `excludeDomains` is answered `200`, and srt reads the client's first bytes. If they form a TLS ClientHello, the opening message of a handshake, TLS ends inside the SRT process, on the tunnel's own socket. If they are not TLS, the CONNECT is tunnelled opaquely, or refused when `refuseOpaqueTunnels` is set.